Who can get a paused agent running again, and will it stay running? In self-hosted Claude Managed Agents, undoing an automatic pause from risk detection, the agent review feature, is a job for an administrator. The agent may not stay active, because the following check is able to pause it once more. Its sandboxes ended with the pause and remain gone. The administrator opens the agent's page and clicks **Resume**.